**Troubleshooting the MCP Inspector's secret store (v2)**

**A secret-store warning appears on stderr, or a footer appears in the web client's settings dialogs.**

*Cause:* the Inspector could not reach the OS keychain and fell back automatically to `~/.mcp-inspector/secrets.json`. This happens on Linux without libsecret or a running Secret Service, on a headless server or SSH session that has no D-Bus session, and on Android/Termux. Unless you supplied a key, the file is unencrypted. The warning and the footer are the only signs of the fallback.

*Fix:* choose one of three options.

- Restore a keychain: install libsecret and run a Secret Service such as `gnome-keyring`, or run the Inspector inside a desktop session.
- Encrypt the file with a generated key in `MCP_INSPECTOR_SECRET_KEY_FILE`.
- Set `MCP_INSPECTOR_SECRET_STORE=memory` and re-enter your secrets each session.

**The file store refuses to read or write.**

*Cause:* the key configuration is invalid, and the store deliberately refuses rather than dropping to plaintext. The triggers are a key file that is missing, unreadable or empty, an empty value in `MCP_INSPECTOR_SECRET_KEY_FILE`, or both `MCP_INSPECTOR_SECRET_KEY` and `MCP_INSPECTOR_SECRET_KEY_FILE` being set.

*Fix:* make the key file present, readable and non-empty, give the variable a value, and keep only one of the two variables.

**The encrypted store looks empty and will not be overwritten.**

*Cause:* the passphrase changed or was lost, so the existing file can no longer be decrypted. The Inspector reads it as empty and refuses to overwrite it.

*Fix:* restore the original passphrase. If it is gone, delete the file and enter the values again.